"Can't we just flag each request?" asks a backend developer at an event-planning app. Venue clients, other customers and the staff's own experiments share one AWS account on Amazon Bedrock, and only some clients should have their data go unretained.

A flag won't do it, because zero data retention (ZDR) for end customers on Amazon Bedrock applies to a whole AWS account. Once an account is opted in, ZDR covers everything it sends to the models in AWS's program. That program might not include every model that the company's terms cover, so the models get checked later in setup.

The fix is a second AWS account that isn't opted in, holding end customers who aren't eligible and the company's own usage. An account that already serves end customers with Enterprise Frontier Safeguards is the wrong pick for ZDR, and a different one should be chosen.